**A filterable view of feedback by theme**

To explore individual issues after an analysis, it helps to have all feedback grouped by theme, filterable and labeled with its origin. Claude can build this as an Excel file when asked. An example request in the Claude app reads: "Create a data workbook (Excel) organizing all the feedback by theme with filters so I can dig into specific issues. Include the source for each piece of feedback (Intercom, NPS, or interview) and use professional formatting with frozen headers." NPS here refers to Net Promoter Score survey responses.